Counting tokens through the Bedrock client became possible in Anthropic's TypeScript Bedrock SDK on 2026-12-16. A developer who calls Claude on Amazon Bedrock from TypeScript and finds no token counting on that client should check which release of `@anthropic-ai/bedrock-sdk` is installed, because the support arrived in version 1.4.0.